**Q: Once I approve, how do the email and meeting get recorded in HubSpot, and what summary does crm-autopilot give?**

In the cleanup example for crm-autopilot, from Anthropic's Small Business plugin, the Apr 18 email is logged as an email activity, and the Apr 20 calendar meeting is logged as a call activity with attendees Sarah, Ben and the newly created Maria. The closing report lists each change written: the two activities, the updated next step and the new contact. It notes "Close date unchanged per your call," says the deal stage was only flagged as consistent with reality, and ends with a HubSpot reference to the deal, shown as "[HubSpot: Acme Q2 Expansion]".